Hana runs releases for a small mobile studio and has written agent instructions that cover both drafting the changelog and publishing the build. She first wrote everything as rigid commands, and the changelogs came out stiff. She then loosened everything, and worried about the publishing step being improvised.

An Agent Skill, the `SKILL.md` instructions she is writing, doesn't need one level of strictness throughout. The principle in Agent Skills is to match how specific an instruction is to how fragile the task is. Most skills contain a mix of flexible and strict parts, and each part gets calibrated independently. Hana can describe loosely what a good changelog covers, since wording can vary safely, and spell out the publishing sequence exactly, since that is the part that breaks.